**Q: A colleague mentioned an education tool called Dolly that runs on Claude. What does it actually do?**

Dolly is a small education company whose platform helps UK teachers save time. According to Anthropic's Dolly case study, the platform uses Claude, Anthropic's AI model, accessed through Amazon Bedrock, the AWS service that Dolly uses for model inference. It does three main jobs for teachers: it instantly grades assignments, it generates research-backed lesson content, and it creates detailed student progress reports. Anthropic's case study lists Dolly under the education industry, gives its location as Europe, and names AWS as the partner.